Limiting what users may install reduces how many Claude Code mods load, yet it does nothing to the `$.http.fetch` requests of the mods that remain allowed. The restriction reaches mods in the first place because every mod is a plugin, one that executes code inside Claude Code. Whether a user can install a given mod is therefore settled by the organization's plugin controls, for example `strictKnownMarketplaces`.